**Clearing a finished job from the sidebar**

Elena, a freelance bookkeeper, has finished with a client, and the client's Cowork project clutters her list. She hesitates to remove it, since the project points at a folder holding years of spreadsheets.

Archiving suits this. She opens the project's menu in the sidebar and chooses **Archive**. The project leaves her list, and the local folders she attached aren't touched: her spreadsheets stay exactly where they are on disk. The project's metadata is deleted, though, which means its name, instructions, links and memory. She copies any instructions she wants to reuse before archiving. The deletion has one exception: where an organization deploys Claude Desktop with its own model provider, archiving keeps the name, instructions, links and memory.